**Need a paste-ready example of a Claude Code plugin marketplace defined directly in `settings.json`.**

Claude Code calls this an inline marketplace. It goes under `extraKnownMarketplaces` with a `settings` source. This one declares a single plugin, `code-formatter`, hosted on GitHub:

```json
{
  "extraKnownMarketplaces": {
    "team-tools": {
      "source": {
        "source": "settings",
        "name": "team-tools",
        "plugins": [
          {
            "name": "code-formatter",
            "source": {
              "source": "github",
              "repo": "acme-corp/code-formatter"
            }
          }
        ]
      }
    }
  }
}
```

The `name` value `team-tools` matches the marketplace key, as required. Each item in `plugins` has its own `name` and its own `source`, which must reference something external such as GitHub or npm. Enable the plugin separately by setting `"code-formatter@team-tools": true` in `enabledPlugins`.